**Timeline of a first deploy: Claude Gateway on Cloud Run with Terraform**

The Terraform example in `examples/gateway/gcp/terraform/` of anthropics/claude-code reaches a working Claude Gateway through several applies in a set order.

**Stage 1: the registry alone.** After `terraform init`, a targeted apply creates the Artifact Registry repo and nothing else. The `-target` warning that appears is expected.

```bash
terraform apply -target=google_artifact_registry_repository.repo
```

**Stage 2: the image.** Terraform neither builds nor pushes the image, which is the reason the apply is split. The user runs `gcloud auth configure-docker us-east5-docker.pkg.dev --quiet`, then builds and pushes, with `VERSION` holding the Claude Code release version.

```bash
docker build --platform=linux/amd64 --provenance=false \
  -f ../Dockerfile -t "us-east5-docker.pkg.dev/<project>/claude-gateway/gateway:${VERSION}" ..
docker push "us-east5-docker.pkg.dev/<project>/claude-gateway/gateway:${VERSION}"
```

**Stage 3: the full apply.** An untargeted `terraform apply` follows the push. During this first apply, `public_url` in the gateway's config file, `gateway.yaml`, is still at its placeholder.

**Stage 4: the real URL.** The user reads the `service_url` output, which is the `run.app` URL, and sets `public_url` to it, or to a load balancer hostname where one is used. A re-apply follows.

**Where the user works from.** The `ingress` variable is internal-only by default, so the service has no public URL. Public ingress could not serve clients, since Claude Code's `/login` accepts gateway hosts only on private addresses. The two-pass OAuth bootstrap must be completed from inside the VPC or from a corporate network connected by Private Service Connect.